A father of three buys groceries at Walmart, household goods at Target and most other things on Amazon. He would like one place to ask what he has bought, and he also wants a say in which companies get to see those purchases.

Subtotal: For Shoppers, a plugin listed in the Claude marketplace, covers both needs. It connects Claude to a shopper's own purchase history from the retail accounts the shopper links through Subtotal, such as Walmart, Target and Amazon. It also lets the shopper control which brands receive their purchases.

He adds the plugin from its marketplace listing with the "Add to Claude" button, signs in to Subtotal with his email, and links each retail account. After that he can ask Claude about the purchases in those linked accounts and choose which brands receive them.